**Claude Code keeps refusing to edit the same file in my worktree, saying the path "cannot be safely resolved". Every other file works. What's special about this one?**

A repeated block on one file likely means its path runs through a committed symlink whose target contains `..`. An example is:

```text
docs/current -> ../README.md
```

In a session isolated in a worktree, the worktree-isolation guard resolves symlinks to confirm that a write stays out of the shared checkout, and it blocks the write when it can't resolve the path. Ask Claude to edit the target file by its real path instead of through the link. For the example above, that means editing `README.md` directly and leaving `docs/current` out of the path.